The portfolio-rebalance-review skill in Anthropic's Claude for Financial Advisors plugin drafts a rebalance plan and goes no further toward trading. Its execution note says that the skill never stages, places or executes an order. The plan is a draft for the advisor to weigh, and any orders that follow from it go through the advisor's own custodian workflow.